The dispatcher in a job-board monitoring app looks for tool calls named "browser" and reads an action field from the input. It never matches anything, and when the developer logs a response he sees three separate calls with names like `navigate` and `read_page`.

That is the normal shape for the Claude API's browser use tool, declared as `{"type": "browser_toolset_20260801"}`. Claude calls the toolset's member tools, such as `navigate`, `read_page`, `left_click`, `type` and `screenshot`, and often makes several calls in one turn. In each `tool_use` block:

- `name` is the member tool, for example `left_click`.
- `"toolset_name": "browser"` marks it as a browser toolset call.
- `input` holds only that member tool's parameters.

The dispatcher should recognize browser calls by `toolset_name`, choose the action from `name`, and go through every `tool_use` block in the turn.